One iteration of eval hill-climbing, the loop run by `/claude-api hillclimb`, has four parts. The eval is run against the Claude-powered app. The failures from that run are read. Something in the app's codebase is changed. The eval is then run again. What varies from one iteration to the next is the codebase, while the eval itself remains fixed for the whole loop.